The QuickDesign skill (anthropics/claude-plugins-community) asks Claude for a hallucination self-check before requesting approval of an edited image. It states that Nano Banana (`nano-banana-2` in its sample plan) and other image-edit models routinely produce anatomical glitches: severed wrists, floating hands, six-fingered grips, double earrings on one ear, mismatched eyes, distorted mouths and props phasing through hands. Claude is to inspect the rendered image with the Read tool first. If something is clearly broken, it regenerates immediately without asking, at about 12 credits.